One hour or five minutes: Claude Code 2.1.108 introduced an environment variable for each of these prompt cache lifetimes, known as TTLs. To keep cached prompts for 1 hour on API key, Bedrock, Vertex or Foundry, a user opts in with `ENABLE_PROMPT_CACHING_1H`. To hold the TTL at 5 minutes, the variable is `FORCE_PROMPT_CACHING_5M`. Setups that already rely on `ENABLE_PROMPT_CACHING_1H_BEDROCK` continue to work, because that name is still honored even though it is deprecated.